During a design review, an architect at a media company is shown two proposals for the functions that a Claude agent will call. One lists many single-purpose actions, and the other lists pieces so slight that it is hard to see them getting anything done. She needs a test for judging each one.

An agent is Claude given a goal and tools that it combines itself, and each tool should meet two conditions. It should be general enough to be useful in multiple contexts, and specific enough to accomplish meaningful work when combined with the others. In Claude Academy's example video agent, `generate_image` creates images from text prompts and `text_to_speech` converts text to audio. Each does real work, and together with `bash` and `post_media` they support both fully automatic and collaborative video requests. The architect can hold every proposed tool to both conditions.